**How can I spot a stale task message from a previous run in the TypeScript Agent SDK? Should I parse a timestamp out of `run_id`?**

Don't parse it; compare it. `run_id` (Agent SDK v0.3.292 or later) identifies one run of a task, and a single task's run IDs, compared as plain strings, sort by when the runs started. If an incoming message's `run_id` sorts before the run you're displaying, it's a late message from an earlier run. Beyond that comparison, treat the value as opaque.

```typescript
const isLate = (incoming: string, shown: string) => incoming < shown;
```

Some messages have no `run_id`. One example is the `task_notification` a resumed session emits to close a task that the earlier process started. Attribute those by `task_id`.